Repeating the Anthropic API address right after logging in looks redundant, yet it covers a real case in the `ant` CLI: if the `admin` profile was used before, it still holds whatever base URL its first login had. An interactive login for the Admin API therefore takes two commands, both aimed at a profile reserved for organization-admin work and kept apart from daily use. The first requests the `org:admin` scope, and the second is `ant profile set base_url`.

```bash
ant auth login --profile admin --scope "org:admin" --base-url https://api.anthropic.com
ant profile set base_url https://api.anthropic.com --profile admin
```